Spring.new recognized that AI models could generate functional code but that existing solutions still required technical expertise, according to Anthropic's customer story. The company's platform uses Claude to let business teams build applications through natural language prompts. Its CEO, Amitay Gilboa, said: "We believe that people who are not developers still have a lot to say about what tools they need. If we allow them to make their imaginations a reality, we can unlock so much potential for businesses."